**Q: I set `limit=1000` on my Claude Enterprise cost query, so I assume I can skip paging logic. Anything wrong with that?**

A large `limit` doesn't guarantee that one response holds everything. The Usage and Cost Analytics API paginates with an opaque cursor, and so does the Spend Limits API. Opaque means you treat the cursor as a token to hand back, without parsing or constructing it yourself.

To cover the whole organization, do both things: set an explicit `limit`, and go through every page. A script that stops after the first page can leave members out of the report. Apply this to each list call in the workflow, including the cost query, `GET /v1/organizations/spend_limits/effective`, and `GET /v1/organizations/spend_limit_increase_requests`.